**Server identity, attestation and admission (MCP Security IG)**

The scope of the Model Context Protocol (MCP) Security Interest Group includes server identity, attestation and admission. This area concerns the requirements for establishing that an MCP server is what it claims to be before a client dispatches to it. It takes in signed assertions, trust roots, and the boundary between verification at the protocol level and verification at the registry level.